**Where tool outputs go in a Claude conversation**

However many tools Claude requests in an assistant turn, the Claude Cookbook's Python example of extended thinking with tools on Claude Sonnet 5.5 sends their outputs back together in a single user turn. It starts an empty list, adds a `tool_result` block (a tool's output, tagged with the ID of the request) for each call, and extends the history with one message:

```python
tool_results = []
for tool_use_block in (b for b in response.content if b.type == "tool_use"):
    ...  # append one tool_result block per request
full_conversation.append({"role": "user", "content": tool_results})
```

That message has the role `user`, and its content is the `tool_results` list.